**How can I tell from the Messages API response that Claude wants to change a file?**

Look at `stop_reason` and the content blocks. With Claude's text editor tool, a request to edit comes back with `stop_reason: "tool_use"`, and `content` includes a `tool_use` block. That block has an `id`, the name `str_replace_based_edit_tool`, and an `input` object describing the operation. Here `claude-opus-5-6` asks to add a missing colon to a Python loop:

```json
{
  "type": "tool_use",
  "id": "toolu_01PqRsTuVwXyZAbCdEfGh",
  "name": "str_replace_based_edit_tool",
  "input": {
    "command": "str_replace",
    "path": "primes.py",
    "old_str": "    for num in range(2, limit + 1)",
    "new_str": "    for num in range(2, limit + 1):"
  }
}
```

The `command` field names the operation and `path` names the file. For `str_replace`, `old_str` is the text to find and `new_str` is its replacement. In that same response, a `text` block explaining the missing colon came before the tool call.